**Spending a small test budget on Claude API latency measurements**

Timed runs against the Claude API are billed, so a limited budget forces choices about how each change is measured. The rule is to take the cheapest route that can actually see the change.

**Is it a limit?** Count on recorded runs. The recordings already exist.

**Does it act on the shape of traffic?** Read the logs.

**Is it caching, a shorter prompt or a per-call setting?** Time one request shape with a probe, a small timing harness for that request.

**Does it change what the model sees or writes across a task?** Use the whole eval, the project's quality test suite. The cheaper routes can't see this kind of change.

Two costs remain after the route is chosen.

The first is the quality check. A timing carries no information about whether answers held up, so a change timed with the probe on one request still faces the eval before it counts as a win. The probe answers the speed question cheaply and leaves the quality question open.

The second is repeats. The noise in a comparison is found by running the current, unchanged setup twice on the eval and taking the gap between the two runs. Without that gap there is nothing to judge a difference against.

When the budget can't cover those repeats on the full eval, run them on a slice of it. The result then supports a statement such as "faster on this slice". It is reported as a direction, and no figure in seconds is claimed from it.